The `display` field inside the Claude API's `thinking` parameter defaults to omitted on Fable 5/5.1/5.2, Mythos 5/5.1/5.2, Opus 4.7+ and Sonnet 5+. With that default, the thinking text in a stream is empty. Setting `"display": "summarized"` opts in to summarized thinking text, which a Python SDK handler reads from `thinking_delta` events.

```python
with client.messages.stream(
    model="claude-opus-5-6",
    max_tokens=64000,
    thinking={"type": "adaptive", "display": "summarized"},
    messages=[{"role": "user", "content": "Estimate the cost of a road trip"}]
) as stream:
    for event in stream:
        if event.type == "content_block_delta" and event.delta.type == "thinking_delta":
            print(event.delta.thinking, end="", flush=True)
```